# How to write sample interactions for a Claude support chatbot

Sample interactions are short customer exchanges placed in the prompt to guide Claude's replies. These steps follow Anthropic's Acme Insurance chatbot, a Python application that calls Claude Opus 5.6 through the Claude API.

**1. Finish the static content first.** Write the company and product information, then turn to the samples.

**2. Plan at least 4–5 "good" exchanges.** Each should represent your ideal customer interaction. A sample may also include elements such as guardrails (rules on what the assistant does and doesn't do) and tool calls.

**3. Give each sample a different job.** Acme's five samples are spread across these tasks:

- turning down a product that Acme doesn't sell (commercial insurance)
- stating business hours
- explaining car insurance
- explaining electric car insurance
- beginning a quote

**4. Use one consistent layout.** Acme's `EXAMPLES` string starts with an introductory sentence and puts each exchange in a numbered tag pair, from `<example 1>` through `<example 5>`. `H:` labels what the customer says and `A:` labels the assistant's answer. The opening line and the second sample look like this:

```python
EXAMPLES = """
Here are a few examples of how you can interact with customers:

<example 2>
H: Hi, what are your business hours?

A: Our business hours are Monday to Friday, 9 AM to 5 PM EST.
If you have any questions or need assistance, feel free to reach out during those times.
How else can I assist you today?
</example 2>
"""
```

The closing tag repeats the number, as in `</example 2>`. The `H:` and `A:` labels are ordinary text within the prompt string, so all five exchanges fit in a single Python constant.